Sessions won't start in Claude Desktop on third-party (3P), and the connectors from the saved configuration are neither listed nor running: these are the effects of a saved API key that the app's connection uses but the app can't decrypt. The connectors stay missing until decryption works again, and the app leaves the saved file unchanged in the meantime. The user sees the condition announced in a banner that reads **Claude can’t read your saved key**.